**We want staff to log in to AWS from inside Claude Desktop on 3P instead of using a shared Bedrock key. What switches that on?**

The feature is called in-app AWS sign-in, and it is available when you deploy Claude Desktop on 3P with Amazon Bedrock. It turns on when all four `inferenceBedrockSso*` keys are set in the configuration. With the full set in place, the app shows a **Sign in with AWS** page at first launch, and users authenticate through IAM Identity Center without needing the AWS CLI on the device. A partial set does not enable in-app sign-in. If you filled in only `inferenceBedrockSsoStartUrl` and `inferenceBedrockSsoRoleName`, for example, the feature stays off until the remaining keys are supplied.